A backend developer named Tunde keeps his payment provider's API key in a `.env` file at the root of his project. Before each Claude Code session he moves the file to his desktop, and afterwards he moves it back.

He can stop shuffling the file. Claude Code's `permissions.deny` setting is meant for files that hold API keys, secrets or environment values. For a file that matches, Claude Code leaves it out of file discovery and search results, denies reads of it, and blocks the Edit and Write tools on its path.

```json
{
  "permissions": {
    "deny": ["Read(./.env)"]
  }
}
```

The protection has a limit that Tunde should know. Other commands can still reach the file unless the sandbox blocks them. A script that opens `.env` itself is one example, so if his project has such scripts, he enables the sandbox as well.